Disabling telemetry does not stop Claude Code 2.1.300 from gzip-compressing the large requests it sends to api.anthropic.com; that release made compression apply in this case too. A user who wants those requests sent without gzip has a separate switch, shown here with the value that disables it:

```bash
CLAUDE_CODE_GZIP_REQUEST_BODIES=0
```